**Do roles inherit from a parent organization for Security posture?**

*I figured we could grant Can manage once at the parent level and have it cover the claude.ai Security posture page of the organizations beneath it.*

They don't carry down for this page. The member has to hold the role in the organization whose page they want to open, and holding it in the parent organization isn't enough. This applies to every kind of access: **Owner**, **Primary owner**, a custom role with **Owner access**, **Can manage**, and **Can view**. Grant the role in each organization that needs it.

A role also gives access only if Security posture is available to that organization in the first place. A member whose roles provide none of the access listed above cannot see the page.